**Is there ever a reason to set up both claude.ai organization settings and Claude Code managed settings for one plugin? It feels like doing the job twice.**

Yes, when your audience is split. On a Team or Enterprise plan, use both routes if the plugin is meant for people in chat and Cowork and also for developers whose Claude Code sessions don't sync from a claude.ai account. Organization settings put the plugin on members' claude.ai accounts, which covers chat, Cowork and Claude Code sessions that sync from those accounts. Developers without that sync fall outside this route, so managed settings have Claude Code install the plugin on their machines. The duplication is limited, since the same Git repository serves as the marketplace for both routes.